Tomás is building an animated museum guide that runs on a headless Linux box and must supply its own picture and voice to a video session. The Zoom Video SDK for Linux accepts custom media through four pointers in `ZoomVideoSDKSessionContext`, the struct passed to `joinSession`. `externalVideoSource` is an `IZoomVideoSDKVideoSource*`, a video source for injection. `virtualAudioMic` is an `IZoomVideoSDKVirtualAudioMic*`, a virtual microphone for injecting audio. `virtualAudioSpeaker` is an `IZoomVideoSDKVirtualAudioSpeaker*`, a virtual speaker for headless use. `preProcessor` is an `IZoomVideoSDKVideoSourcePreProcessor*` for video preprocessing. The partner-built Zoom plugin for Claude lists all four in its Linux API reference.

```cpp
void attach(ZoomVideoSDKSessionContext& ctx,
            IZoomVideoSDKVideoSource* video,
            IZoomVideoSDKVirtualAudioMic* mic,
            IZoomVideoSDKVirtualAudioSpeaker* speaker,
            IZoomVideoSDKVideoSourcePreProcessor* pre) {
    ctx.externalVideoSource = video;
    ctx.virtualAudioMic = mic;
    ctx.virtualAudioSpeaker = speaker;
    ctx.preProcessor = pre;
}
```